**Q: I skipped the analyzer subagent this round and wrote a small prompt tweak for my Claude app myself. The noise-floor rule is only for analyzer proposals, right?**

It applies to both. In eval hill-climbing, where you change the app, rerun a fixed eval and keep or revert, the noise floor is the score variation you measured between runs of unchanged code. A change with a smaller effect gets kept or reverted largely by chance, whoever wrote it. Spend a round only on a change the eval can detect.

There is one exception: a fix that the user asked for by name still gets its round. If you expect that fix to land inside the noise floor, say so in the round's status message.